An online shop drops generated product taglines straight onto its listing pages. Now and then a listing shows "Sure, here's a tagline:" ahead of the real copy. The developer once suppressed this by writing the reply's first word himself, but Claude Sonnet 5.6 rejects such a request with a 400 error.

Writing the first word is a prefill, an `assistant` message placed last in `messages`, and the Claude API accepts it only on Claude 4.5 and earlier models. To skip a preamble without one, ask for a direct answer in the system prompt, sent in the `system` field. A Python request would include:

```python
system="Answer directly with the tagline. Do not add an introduction.",
messages=[{"role": "user", "content": "Write a tagline for a wool blanket."}],
```

This request doesn't guarantee the opening words, so the shop's code should still inspect the text before displaying it.